**Sometimes my Claude tool loop hits the token limit and I get no answer text and no tool call. Do I have to start over?**

No. When a Messages API turn ends with `stop_reason == "max_tokens"` and has content but neither a text block nor a tool call, it hit the cap mid-thought. The Claude Cookbook's manual Python zoom-tool loop hands the partial turn back and asks for a concise answer. This check runs after tool calls have been handled:

```python
if (
    response.stop_reason == "max_tokens"
    and not any(block.type == "text" for block in response.content)
    and response.content
    and not nudged
):
    nudged = True
    messages.append({"role": "assistant", "content": response.content})
    messages.append(
        {
            "role": "user",
            "content": "You ran out of output tokens. State your final answer concisely now.",
        }
    )
    continue
```

The `nudged` flag starts as `False` before the loop and limits this request to one attempt.